Feature availability on Claude Models on Google Cloud (Anthropic managed) tracks the first-party Claude API. Anthropic operates the platform, so whatever the Claude API supports is the starting assumption. A listed set of features departs from that baseline, among them fast mode, MCP tunnels, computer use, self-hosted sandboxes and user profiles, and each of those has its own status. Statements about Vertex AI or plain "Google Cloud" availability refer to Google's Vertex AI and don't describe this platform.